**Can one vault hold a staging key and a production key, both named `NOTION_API_KEY`?**

Not while both are active. In Claude Managed Agents (beta), every credential in a vault (the credential store that sessions attach) has an identifying key, and it must be unique among that vault's active credentials. For environment-variable credentials the key is `secret_name`. For MCP credentials, which authenticate to MCP servers, it is `mcp_server_url`. Creating a second active credential with the same value returns a 409.

Uniqueness is per vault, so you can keep staging and production in separate vaults, or give the two secrets different `secret_name` values. Archived credentials don't count: archiving one purges its secret and frees the key for a replacement.